# Countdown schedule for a Sign in with Claude launch

A recipe site wants Sign in with Claude (beta; behavior can change) open to every Claude user. This schedule orders the Claude Console work so that the slow items come first.

**As early as possible: settle the homepage.** It has to sit on a domain that the site owns, since a shared domain from a hosting service isn't accepted. Set it on the OAuth app's **Appearance** tab or in the **Prove your domain** step of the checklist on the app's page. Confirm that someone can edit the domain's DNS records, which is unnecessary only if the organization has proven the domain before.

**Same day: start the DNS clock.** Publishing can ask for a TXT record that shows control of the domain, and DNS changes can need as long as 48 hours. The **Prove your domain** step hands out the record ahead of submission.

**Before submitting: freeze the addresses.** Decide the final homepage hostname and register each redirect URI, the address that the browser returns to after sign-in. Edits made afterward can trigger a review and restrict sign-in, and a redirect URI added then must be on a proven domain, with loopback addresses such as `localhost` exempt.

**Submission day:**

1. Save pending edits on every tab, because unsaved changes block publishing.
2. Click **Submit for review** on the app's page.
3. If **Prove your domain** appears, add the TXT record, click **Check**, and click **Continue** when the domain reads **Proven**.
4. If **Include your connectors** appears, read how connectors are submitted with the review before selecting any.
5. Select the terms checkbox if there is one, and click **Submit for review**.